**cURL example for an activity poll?**

*Need a working request for recently active Compliance API remote sessions. Also, can page two send just the token?*

This lists Claude Enterprise remote sessions with transcript activity since a given time, using a Compliance Access Key with the `read:compliance_user_data` scope:

```bash
curl --fail-with-body -sS -G \
  "https://api.anthropic.com/v1/compliance/apps/sessions/remote" \
  -H "x-api-key: $ANTHROPIC_COMPLIANCE_ACCESS_KEY" \
  -H "anthropic-version: 2026-10-21" \
  --data-urlencode "order_by=updated_at" \
  --data-urlencode "updated_at.gte=2026-12-03T08:00:00Z" \
  --data-urlencode "limit=500"
```

Substitute your own start time, which must be within the last 30 days on the first page. For later pages, resend every one of these parameters unchanged and add `page` with the previous response's `next_page` value. Keep going until `next_page` is `null`. The list tracks new activity as it happens and finishes once it catches up to the present.